**Q: First week with the Claude Python SDK. In what order do the pieces go when I want feedback labeled as JSON?**

Use structured outputs, which make Claude's response follow a schema that you supply. Import Pydantic's `BaseModel`, create the client, describe the answer as a class, call `client.messages.parse()`, and read `parsed_output`:

```python
from pydantic import BaseModel

client = Anthropic()


class Classification(BaseModel):
    category: str
    confidence: float
    tags: list[str]
    sentiment: str


feedback_text = "Great product, but the delivery was slow."
response = client.messages.parse(
    model="claude-opus-5-6",
    max_tokens=1024,
    output_format=Classification,
    messages=[{"role": "user", "content": f"Classify this feedback: {feedback_text}"}],
)

print(response.parsed_output)
```

The class sets the four fields that `claude-opus-5-6` returns, `output_format` attaches that class to the request, and the user message carries the text to classify. The final line prints the classification.